**Q: My dashboards show nothing from Claude Code. Am I right that I can print the metrics straight to my terminal as a test before digging into the collector?**

Yes. The troubleshooting guide in Anthropic's claude-code-monitoring-guide repository recommends exactly that: test with console output first. Set the metrics exporter to `console`, set the export interval to `1000`, and run a short prompt through Claude Code:

```bash
export OTEL_METRICS_EXPORTER=console
export OTEL_METRIC_EXPORT_INTERVAL=1000
claude -p "test"
```

Metric output should then appear in the console. In the guide, this test comes right after verifying that telemetry is enabled with `export CLAUDE_CODE_ENABLE_TELEMETRY=1`. The `console` value is for the test; when the guide later lists the required variables, it says `OTEL_METRICS_EXPORTER` should be `otlp`.